Sam's project-tracking server tailors its self-description to whoever signed in. After a colleague placed a cache in front of it, one teammate began seeing guidance written for another teammate's account.

The fix in Model Context Protocol (MCP) version 2026-07-28 is the `cacheScope` field of the `DiscoverResult` returned for `server/discover`. Sam sets it to `"private"`:

```json
"cacheScope": "private"
```

A private response MAY be cached and reused, but only within the same authorization context. Caches MUST NOT be shared across authorization contexts; for example, a different access token requires a different cache. The colleague's cache therefore has to keep each token's stored response apart and never hand one token's copy to another. The value `"public"` would be wrong here, since it declares that the response has no user-specific data.